"If the kiln database never faces the internet, what does Claude actually get to see?" A developer at a tile manufacturer is trimming the output of a firing-log tool and wants to know which pieces leave the plant network.

The setup uses Claude Managed Agents (beta, header `managed-agents-2026-04-01`) with a self-hosted worker acting as client to an internal Model Context Protocol (MCP) server whose tools are declared as custom tools. The MCP connection itself runs from the sandbox to the server on the company's network, and the server needs no inbound connectivity from outside.

Three things go to Anthropic: the tool definitions declared on the agent, the input of each tool call, and the result the worker posts back. For the firing-log tool, that means its name, description and schema, the batch number requested, and whatever log text the worker returns.